Pressing Esc Esc, typing `/rewind`, or using the message menu in a cloud Code session all led to the same feature as of Claude Desktop v1.30096.1 (2026-08-13): Rewind. That version extended it to cloud sessions. It also stopped messages that had been rewound away from coming back upon reopening a rewound cloud or Remote Control session.